Before adopting community plugin collections, a farming cooperative wants to vet 25 GitHub repositories in one batch. The developer knows that reads have a generous allowance, so she is surprised when the batch stalls after ten checks.

The check that she runs is marketplace validation in the Plugins API for Claude Enterprise organizations, which examines marketplace content before it is connected. Two limits apply to it, each per organization:

| Limit | Covers |
| --- | --- |
| 300 requests per minute | Every `GET` endpoint, plus marketplace validation |
| 10 requests per minute | Marketplace validation only, across both endpoints |

Because `validate_repository` and `validate_archive` share the 10, alternating between them gains nothing. Each validation also counts toward the 300 reads. Both limits are checked before the request body is read.

She should send at most ten validations a minute, which spreads 25 repositories over three minutes, and wait for `retry-after` on any `429`.